**The value of `ANTHROPIC_IDENTITY_TOKEN_FILE` with spiffe-helper**

`ANTHROPIC_IDENTITY_TOKEN_FILE` is the environment variable that tells a workload using Workload Identity Federation with the Claude API where its identity token file is. When the token is a SPIRE JWT-SVID (a signed JWT carrying the workload's SPIFFE ID) written by a spiffe-helper sidecar in Kubernetes, the variable belongs on the application container:

```text
ANTHROPIC_IDENTITY_TOKEN_FILE=/var/run/secrets/anthropic.com/token
```

The path has two parts, both taken from the helper's configuration. The directory is `cert_dir`, set to `/var/run/secrets/anthropic.com`, and the file name is `jwt_svid_file_name`, set to `token`.